A warehouse shift-handover bot works all morning after a restart, then answers every request with `401 Unauthorized`. The team's workaround is to reboot it now and then. At startup the bot fetches one Microsoft Entra ID access token and keeps sending it to Claude in Microsoft Foundry.

For Entra ID requests, a `401` means checking that the token is valid and hasn't expired. These tokens typically expire after 1 hour, which fits the symptom. In the Python SDK, the client accepts a token provider for Entra ID authentication through `azure_ad_token_provider`:

```python
from anthropic import AnthropicFoundry
from azure.identity import DefaultAzureCredential, get_bearer_token_provider

token_provider = get_bearer_token_provider(
    DefaultAzureCredential(), "https://ai.azure.com/.default"
)

client = AnthropicFoundry(
    resource="example-resource",
    azure_ad_token_provider=token_provider,
)
```

Direct HTTP callers send the token in the `Authorization: Bearer {TOKEN}` header and need to obtain a fresh one when it expires.